Sam holds the Admin role in a nonprofit's Claude organization. Staff keep asking for the newer Slack experience in which Claude remembers context and follows up by itself, but Sam cannot complete the move or choose the channels.

The feature they want is Claude Tag, the successor to the earlier Claude in Slack, available in beta on Team and Enterprise plans. The obstacle is Sam's role. To move over, the organization's Primary Owner or Owner opts the organization in. Setting up Claude Tag's access and channels is also limited to a Primary Owner or Owner, and the Admin role can't do it.

Sam should take the request to someone in one of those two roles. After the Claude app is installed, that person provisions Claude's identity, connects tools and repositories, and picks the channels. Staff don't need any individual setup once a channel is ready.